**Claude Tag analytics page**

The Claude Tag analytics page is at https://claude.ai/analytics/claude-tag. It reports spend for Claude Tag, which is Claude working inside a team's Slack channels, and it breaks that spend down in two ways: by channel and by kind of work. The page does not display the individual messages people send Claude. An admin can use it to learn how much spend comes from a channel such as `#launch-week`, but not to read what anyone in that channel asked.